For years, a university robotics group has run simulation scripts on a pool of virtual machines that its own staff built. A graduate student wants a Claude agent to launch those scripts there, but assumes that only a big-name sandbox vendor would work.

No particular vendor is required. Self-hosted sandboxes, a beta feature of Claude Managed Agents, move the agent's tool execution into infrastructure you control, and the worker can be built on any sandboxing platform. The worker is a process that serves a `self_hosted` environment, which acts as a work queue. It claims a session, runs each tool call that Claude requests, and posts the result back.

The group can start from a prebuilt worker in the `ant` CLI or the Python, TypeScript, or Go SDK. Anthropic keeps running the agent, so tool inputs and outputs still flow to Anthropic's side.